Chapters that used to fit a novelist-support app's length budget suddenly overflow it. The manuscripts have not changed. The only edit was moving from `claude-opus-4-6` to `claude-opus-4-7`, while the budget still relied on sizes measured before the move.

The tokenizer explains it. Claude 4.7 and later models, along with Claude Mythos Preview, use a newer tokenizer, so the same input text produces approximately 30 percent more tokens than on earlier models. The exact increase depends on the content and the shape of the workload, so multiplying old figures by a fixed factor is unreliable.

The fix is to recount with the Claude API's token counting endpoint against the model the app will use. In the Python SDK:

```python
response = client.messages.count_tokens(
    model="claude-opus-4-7",
    messages=[{"role": "user", "content": chapter_text}],
)
print(response.json())
```

Counts measured against earlier models should not be reused.